**Hiding sensitive inputs from a co-browsing agent**

Keeping a sensitive field out of the support agent's view takes two steps in the Form Completion Assistant quick start, a pattern from the Zoom plugin in Anthropic's knowledge-work-plugins repository. First, every such input is marked with `class="pii-mask"`:

```html
<input name="dob" class="pii-mask" type="date" placeholder="Date of Birth">
```

Second, the Zoom Cobrowse SDK is told which CSS selector to mask. That instruction travels in the SDK settings under the name `piiMask`:

```javascript
piiMask: { maskType: "custom_input", maskCssSelectors: ".pii-mask" }
```